**Q: I'm new to Claude's advisor tool and building a research assistant. Do I have to write instructions telling the model when to ask for advice?**

Usually not for research work. The advisor tool (beta, type `advisor_20260301` in the Messages API) pairs a faster executor model with a higher-intelligence advisor model, and it comes with its own built-in description. That description encourages the executor to consult the advisor early in a complex task and again when it runs into trouble. For research tasks this default is typically enough, so you can add the tool and begin without extra prompting.

Coding is a different case: Anthropic provides a suggested system prompt for coding tasks to get more consistent advisor timing.